**I expected `Resources` on a new Claude Managed Agents session to be a `[]string` of file IDs, but my editor shows some union type. What goes in there in Go?**

The element type is `anthropic.BetaSessionNewParamsResourceUnion`, and `Resources` is a slice of those. A union in the Anthropic Go SDK is a struct in which you fill the variant that you want. For an uploaded file that variant is `OfFile`, which takes a pointer to `anthropic.BetaManagedAgentsFileResourceParams`:

```go
Resources: []anthropic.BetaSessionNewParamsResourceUnion{{
    OfFile: &anthropic.BetaManagedAgentsFileResourceParams{
        FileID:    file.ID,
        MountPath: anthropic.String("/data.csv"),
    },
}},
```

`FileID` says which uploaded file you mean, using the ID that `client.Beta.Files.Upload` returned. `MountPath` chooses the path at which the file is mounted, and its value is wrapped in `anthropic.String`, whereas `FileID` is assigned directly. The whole field sits in the `anthropic.BetaSessionNewParams` passed to `client.Beta.Sessions.New`.